Users generally have a say in what happens to the details they give an AI. As that information moves through the places it can end up, each point along the way usually comes with a setting that gives the user control. Claude Academy makes this point in its 5-minute video "What does AI know about me?"